# Worked example: planning the crystal arc of a perfume promo

The QuickDesign skill in anthropics/claude-plugins-community illustrates narrative arcs with an editorial perfume promo. It offers a gaze arc (off-camera look, turn to the lens, held gaze with a slight smile), a product arc (no bottle, bottle enters frame, bottle held with the label readable) and a prop-interaction arc. This example follows the prop arc, starting from a source reference image that shows a crystal in the subject's mouth.

**Segment 1** has the crystal between the teeth, in stillness. The source image already matches.

**Segment 2** has her bite down, crack the crystal and chew the fragments. The skill says that Seedance, the video model (Seedance 2.0 in the QuickDesign CLI's list), follows the prescribed action, so naming the crystal in the action line covers the prop's presence.

**Segment 3** calls for an empty mouth, a slow swallow and a faint smile. Here the wanted state contradicts the reference. Seedance reads the reference as a strong visual anchor, more than a style hint, so writing "mouth is now empty — no crystal visible" cannot be relied on to win. This segment gets its own state-matched reference.

To keep the location continuous, each prompt ends with the setting pin, with the placeholder replaced by details of the scene:

```
"in the same exact setting throughout — <specific scene tokens>"
```

The plan summary shown to the user should also address cost. Had all three segments demanded a distinct prop or pose state, the skill's worst case would apply: up to 3 separate nano-banana image edits, roughly 72 credits, on top of 3 reference-to-video (R2V) calls. Seeing that figure lets the user choose a simpler arc.